**Q: If an MCP server never lists one of its skills, is that skill unreachable? I assumed a skill had to show up in a catalog before anyone could use it.**

It is still reachable. SEP-2640, the Model Context Protocol (MCP) Skills Extension proposal created on 2026-04-23, does not require a server to make its skills enumerable. A skill is a directory of workflow instructions containing at least a `SKILL.md`, and each of its files is exposed as an MCP resource. A URI such as `skill://git-workflow/SKILL.md` can be read directly with `resources/read`, whether or not any listing mentions it.

SEP-2640 has Final status and is preserved as a historical record of the accepted design. It does not reflect protocol changes made after finalization, so the current MCP specification holds the authoritative requirements.